To report monthly savings, the engineer behind a library catalog assistant builds a spreadsheet. It compares what retries after refusals cost with what re-caching the catalog would have cost, and she needs to know which write rate belongs in the comparison column.

The retries use fallback credit, a Claude Platform beta enabled by the header `fallback-credit-2026-07-01`. A refusal carries a credit token, and the retry on a fallback model redeems it so that cached tokens are billed as reads. The credit values the cache at the 5-minute cache write price, so that rate goes in the column. For a retry on Claude Opus 4.8 after a refusal on Claude Opus 5.5, she compares 5-minute writes at $6.25 per million tokens with reads at $0.50 per million, in USD. Cache read prices differ by model, so each fallback model gets its own row.